**Weekly channel digest routine (Claude Tag)**

The weekly channel digest is a Claude Tag routine, a job Claude runs on a schedule, that posts one recap at the end of each week. It gives a Slack channel a single place to see what happened. A message like this one creates it:

```text
@Claude every Friday at 3pm Eastern, post a digest of this week in this channel: what got decided, what's still open, and anything waiting on someone.
```

Change the day, time, and timezone to suit your team.